**Telling the Claude API which invite to delete**

When deleting a pending organization invite with the Claude API, the caller identifies the target by putting the Invite's ID in the URL path. For the ID `invite_015gWxCN9Hfg2QhZwTK7Mdeu`, the request to the beta Delete Invite endpoint is:

```
DELETE /v1/organizations/invites/invite_015gWxCN9Hfg2QhZwTK7Mdeu
```

That final string segment is the path parameter named `invite_id`, and Delete Invite takes no other path parameter.